**I thought the tool list only had to go out with the first message. Why does the Rust client send it again each time?**

It sends the tools on every request so that Claude can keep calling them across turns. In the Rust client from the Model Context Protocol (MCP) "Build an MCP client" tutorial (docs version 2026-07-28), all calls to Claude go through one helper, `request_model(&self, messages: &[Message]) -> Result<Vec<Value>>`. It takes the current history and always includes `self.tools`, the MCP server's tools converted for model requests:

```rust
let request = MessagesRequest {
    model: MODEL_ANTHROPIC,
    max_tokens: MAX_TOKENS,
    messages,
    tools: &self.tools,
};
```

`MODEL_ANTHROPIC` and `MAX_TOKENS` are the client's constants for the model and the token limit. The helper returns the reply's content blocks untouched.